**I believe PayPal's MCP server for Claude treats a subscription plan and a subscription as separate things, with separate tools. Have I got that right?**

Yes, the tool names keep them apart. In the Claude marketplace, the PayPal MCP server lists three subscription tools: `create_subscription`, `create_subscription_plan` and `cancel_subscription`. Creating a plan has its own tool, `create_subscription_plan`, distinct from `create_subscription`, which is named for creating the subscription itself. The third, `cancel_subscription`, is named for cancelling a subscription. These three appear alongside the server's tools for products, disputes, invoices, orders, refunds, transactions and shipment tracking, all of which AI agents use to interact with the PayPal platform.